**Worked example: opening one project in two WSL distributions with Claude Code Desktop**

Priya uses Claude Code Desktop on Windows 11 and has two WSL 2 distributions installed, Ubuntu and a second one. Each holds a copy of her project at the same path:

```
/home/you/project
```

She starts a new session in the Code tab. Her prompt box is in the middle of the window, so she looks for the **Runs on** menu, the second control under the box, whose **Other machines** submenu lists distributions. That menu is hidden for her, so she opens the first control, the folder menu, goes to **Environments > Other machines**, and picks Ubuntu.

When she selects the project folder, the workspace trust dialog appears because this is the first session in that folder. She grants trust. Later she clicks "Open in editor", and VS Code opens connected to Ubuntu through Remote - WSL.

The next day she wants the copy in her second distribution. This time she skips the machine menus and selects the `\\wsl.localhost\...` path for that copy in the normal folder picker. Desktop reopens the folder inside the second distribution.

The trust dialog appears again, even though the Linux path matches the one she approved yesterday. Trust is granted per distribution and folder, so her approval in Ubuntu doesn't extend to another distribution. A folder trusted in a distribution also isn't trusted at the same path on Windows.